When Claude asks what is on a page, what should come back? The developer of a plugin-setup helper for a blogging platform has been pasting in a loose list of link labels, which gives Claude nothing to point at afterward.

In Claude's browser use tool (`browser_toolset_20260801`), the `read_page` member's result is a text block in which every element carries a reference, a short bracketed tag that identifies it. The text for a documentation page reads:

```text
link "Documentation" [ref_1]
link "Getting started" [ref_2]
textbox "Search docs" [ref_3]
button "Search" [ref_4]
link "Pricing" [ref_5]
```

The helper returns those lines as a `text` block in the `tool_result`, echoing `"toolset_name": "browser"`. A supported model such as claude-opus-5-6 can then click `ref_2` on its next turn, with no need to find the link in a screenshot first.